The `webinar:read:` scopes for Zoom Realtime Media Streams (RTMS) are an additional group of four that a Zoom General App adds only if it uses webinars. Each one carries the note "if using webinars" in the `zoom-rtms` skill of the partner-built Zoom plugin (anthropics/knowledge-work-plugins). They cover webinar audio, video, transcript and chat.

```
webinar:read:webinar_audio
webinar:read:webinar_video
webinar:read:webinar_transcript
webinar:read:webinar_chat
```